$200 per month is the web subscription price of Anthropic's Ultra plan, a paid Claude plan for individual consumers. Someone subscribing through a mobile app may see a different amount, since pricing there can depend on the app platform. Prices and plans are also subject to change at Anthropic's discretion.